Consider a support tool on the Claude API that opens a fresh conversation for each ticket, always with identical instructions at the top. Savings from automatic prompt caching stay inside each conversation, so the shared instructions need something more. The same holds when one layer of the prefix changes more often than another. Anthropic's cookbook cut cost per task by roughly half on such a queue of independent tasks by marking the static system prefix with one explicit `cache_control` breakpoint.